**Does the Claude Platform on AWS client fall back to some default region if I configure none? Can I skip the region entirely?**

No default exists. The beta SDK client, such as `AnthropicAWS` in Python or `AnthropicAws` in TypeScript, uses a region for two jobs: signing requests with AWS Signature Version 4 (SigV4) and building the base URL. If it needs a region and finds none, it fails with an error. One setup removes the requirement: authenticate with an API key and put a base URL in the `ANTHROPIC_AWS_BASE_URL` environment variable. Both parts matter, because the API key replaces SigV4 signing and the variable replaces URL construction. In other setups, pass `aws_region` (the Python name) or set `AWS_REGION`.